**Skill (Claude Code)**

A skill is a `SKILL.md` file that holds instructions, knowledge, or a workflow for Claude to add to its toolkit. In Claude Code, Claude loads a skill automatically when it's relevant, and you can also invoke one directly:

```
/skill-name
```

Skills follow the Agent Skills open standard. Claude Code extends that standard with invocation control and subagent execution.